**Stopping full uploads while a fallback model answers**

If each turn of a Claude API message thread (beta) goes out as a full-conversation create request while server-side fallback is in use, fallback answers may be the cause. Turns written by a fallback model aren't stored, so the SDK thread helper has nothing to continue from until the requested model answers again, at which point continue requests resume. You can also adopt the fallback model for the conversation. Take the helper's fields and conversation, name the fallback model in `model`, drop `fallbacks`, and create a new thread. In Python those fields and the conversation come from `thread.params`.